A bookkeeper in Halifax tracks spending for a two-person design studio. One partner wants to host a client demo made in Claude, and before approving the expense the bookkeeper asks two things: where the app will physically run, and which currency the charges will be in.

The Claude marketplace listing for Nimbus Land answers both in one sentence: "Nimbus Land is app hosting on servers in Canada, priced in CAD." App hosting means the service runs the studio's app on its servers so that people can reach it online. By the listing's account, those servers are in Canada, and prices are in Canadian dollars, so the bookkeeper can record the cost in CAD.